Priya leads a platform team at a logistics company. One group there runs its Claude agents through AWS and another through Google Cloud, and she wants a list of recent agent runs from each. She wonders whether the call she knows from `api.anthropic.com` exists in both places.

It does. List Sessions, the beta Managed Agents endpoint of the Claude API (`GET /v1/sessions`), can also be called on Claude Platform on AWS and on Google Cloud (Anthropic managed). Each platform has its own URL and its own authentication:

- Claude Platform on AWS: `https://aws-external-anthropic.$AWS_REGION.api.aws/v1/sessions`, signed with AWS SigV4.
- Google Cloud (Anthropic managed): `https://claude.googleapis.com/v1/projects/$ANTHROPIC_GOOGLE_CLOUD_PROJECT/locations/global/workspaces/$ANTHROPIC_GOOGLE_CLOUD_WORKSPACE_ID/invoke/v1/sessions`, with a Google Cloud access token sent as a bearer token.

Priya writes one request per platform and sends `anthropic-version: 2026-10-21` and `anthropic-beta: managed-agents-2026-04-01` with both.